**Q: In my MCP client, the server I tested always returned 50 items per page. Can I hardcode 50 and stop when a page comes back shorter than that?**

Don't do that. In Model Context Protocol (MCP) pagination, the server determines the page size, and clients MUST NOT assume a fixed page size. The 50 you observed is that server's choice, so your client can't rely on it, and the number of items on a page isn't the signal for the end of the list. Look at `nextCursor`, the optional response field that the server includes when more results exist. Clients SHOULD treat a missing `nextCursor` as the end of results.